Before recommending add-ons to the members of his book club, Tobiah, a retired school librarian, likes to know exactly what each one can do. A member has asked him whether the audiobook add-on for Claude comes with a long menu of separate functions that she would have to learn.

It does not. The Audible connector, listed in the Claude marketplace, shows a single entry under Tools, named Recommend. Tools are the functions that a connector lists for use once it has been added to Claude. The listing describes the connector as a way to ask for audiobook recommendations and preview audiobooks from Audible, with requests made by genre, mood, topic or anything else.

Tobiah can tell her that Recommend is the only tool listed, and that she uses the connector by asking for what she would like to hear.